**Guide or reference: the two Claude Platform Admin API pages**

*New to this. Searching for the Claude Admin API gives me two docs pages with similar names. Which one do I open first?*

Open the guide first: `https://platform.claude.com/docs/en/manage-claude/admin-api.md`. It explains how to authenticate to the Admin API, Claude Platform's API for organization management, and how to use it from an SDK or the CLI. Once a call is authenticated and you need specifics, switch to the reference at `https://platform.claude.com/docs/en/api/admin.md`. There you can look up the parameters that each endpoint accepts, the responses that it sends back, and how pagination works. In short, authentication questions go to the guide and per-endpoint questions go to the reference.